**How generated skills are described over MCP**

Some MCP servers generate an Agent Skill's content dynamically. Such a skill is described the same way no matter how a host reaches it: enumerating the catalog with `skills/list` and fetching the single entry with `skills/get` both show the same marker. SEP-2640, the Final Skills Extension created 2026-04-23, places that marker in the entry's `resources` field, where the value is the string `"dynamic"`, written `"resources": "dynamic"`.